**Our LLM gateway sits in front of both Bedrock Mantle and Google Cloud. Can Claude Code skip its own cloud login step?**

Yes, and each provider has its own environment variable. `CLAUDE_CODE_SKIP_MANTLE_AUTH` tells Claude Code to skip AWS authentication for Amazon Bedrock Mantle. `CLAUDE_CODE_SKIP_VERTEX_AUTH` tells it to skip Google authentication for Google Cloud's Agent Platform. Routing requests through an LLM gateway is the typical reason to use either one.

Pick the variable that matches the provider you are using: the Mantle variable covers the AWS side and the Vertex-named variable covers the Google side. You can set them in your shell before launching `claude`, or under the `env` key of a `settings.json` file.